**Telling the user when an automated archive fails**

If a listener in the email-agent demo of anthropics/claude-agent-sdk-demos tries to archive a message and the call throws, the user can still be informed. The TypeScript handler catches the error, logs it, and posts a notification at low priority:

```typescript
try {
  await context.archiveEmail(email.messageId);
} catch (error) {
  console.error("Failed to archive email:", error);
  await context.notify("Failed to archive email", { priority: "low" });
}
```

The Claude Agent SDK demo places this responsibility on the handler: calls to `ListenerContext` methods should be wrapped in the handler's own try-catch.